In Claude Code's `hipaa-default` mod, a plugin for organizations under HIPAA, the `ceiling` value at `tool.check` is `deny` on a mod's or hook's call of any tool that a deny rule in managed settings covers, not only on blocked MCP tools. Rules with content count too, such as `Bash(rm *)` or `Read(path)`, and they are matched as they are for the model. Two things are not held: a shell form that Claude Code only asks the model's user about, and any other rule that a tool applies only while it runs.